**Can the Claude usage inside ClickHouse Cloud go on our Anthropic bill?**

It can, on one condition. ClickHouse Cloud supports linked billing, a feature that is in beta. To use it, your Claude Platform organization must be billed directly by Anthropic. If that is how your organization is billed, you can link it in ClickHouse Cloud. After the link is made, Anthropic bills you for the Claude usage that happens in ClickHouse Cloud. The link covers Claude usage only: any subscription that ClickHouse Cloud charges is billed separately, and some credits can't be used toward the linked usage.